The founder of a language school has a mixed bag of questions on a Monday morning. Sign-ups look lower, one ad campaign may be underperforming, and a student mentioned finding a rival school through Perplexity. She wonders whether one tool handles all of it.

The Anry plugin for Claude, by Flowganise Pty Ltd, includes a component named `anry-bootstrap` whose description spans those topics. It is meant for any question about a site's revenue, conversions, paid ads performance, setup, or what visitors did. It is also meant for how the site is found on Google, and for what ChatGPT, Perplexity, Google AI Mode or Claude answer.

Her questions map onto that description directly. Lower sign-ups concern conversions and visitor behavior, the campaign concerns paid ads performance, and the student's remark concerns what Perplexity answers. She gets `anry-bootstrap` by adding Anry from the Claude marketplace.